**Q: Newbie here. Given a key from the Claude Admin API's key list, how do I see whether it's restricted to a single workspace?**

Read the key's `scope` field, which states where the key can work. It takes one of two forms. A key scoped to one workspace includes that workspace's ID:

```json
{"type": "workspace", "workspace_id": "wrkspc_..."}
```

A key scoped to the organization has no workspace ID in its scope, and it can work in several workspaces:

```json
{"type": "organization"}
```

Checking whether `type` is `workspace` or `organization` therefore answers your question. When you fetch the list, remember that organization-scoped keys never appear under a `workspace_id` filter. Leave that filter out if you want to see both kinds of key.